**Worked example: following a plan approval in a Python Agent SDK chat session**

A developer's chat application creates `client = ClaudeSDKClient(options)`, awaits `client.connect()` a single time, and holds that connection until `await client.disconnect()` at the end. Because the client stays connected, Claude remembers earlier messages from turn to turn. One turn looks like this:

```python
async def turn(client, user_input):
    await client.query(user_input)
    async for message in client.receive_response():
        if isinstance(message, AssistantMessage):
            for block in message.content:
                if isinstance(block, TextBlock):
                    print(block.text, end="")
```

The two `isinstance` checks limit the printing to the text blocks of Claude's own messages.

Suppose that during one turn Claude calls the built-in `ExitPlanMode` tool. Its single input, `plan` (`str | None`), is optional and holds the plan to show the user for approval. The output might be:

```python
{
    "plan": "1. Add a main function to hello.py\n2. Run the file",
    "isAgent": False,
    "hasTaskTool": True,
    "planWasEdited": True,
}
```

Here `plan` is the plan presented to the user. `isAgent` would be True had a subagent called the tool. The optional `hasTaskTool` shows that the Agent tool is available in this context, and `planWasEdited` shows that the user edited the plan before approving.

Three fields are missing from this result. `filePath` is present when the plan was saved to a file. `awaitingLeaderApproval` is present and True when a teammate sent the plan to the team lead for approval, and `requestId` is the optional ID of that request.